The code execution tool, a stable feature of the Claude API, lets Claude compute answers and handle files within a Messages API conversation. After the tool is added to a request for a supported model such as `claude-opus-5-6`, Claude first evaluates whether running code would help answer the question. Any code it runs stays inside a secure, sandboxed container. Claude then provides its results together with whatever charts, calculations or analysis it generated along the way.